The per-group `allowFrom` array in the Telegram plugin's `access.json` restricts which senders can trigger the Claude Code bot within one Telegram group. It sits inside that group's entry under `groups` and is separate from the top-level `allowFrom`, which lists users allowed to DM. When the per-group array is empty, any member can trigger the bot, still subject to the entry's `requireMention` setting.

```jsonc
"groups": {
  "-1001654782309": {
    "requireMention": true,
    "allowFrom": []
  }
}
```